**Q: I'm building a fairly elaborate agent for a Claude Code plugin and its system prompt keeps growing. How long is reasonable, and is there a point where I should stop?**

Plugin-dev's system prompt design guide (`system-prompt-design.md`) sizes its largest tier, the "Comprehensive Agent", at about 2,000-5,000 words. A prompt at that level has a complete role with background, comprehensive responsibilities, a detailed multi-phase process, extensive quality standards, multiple output formats, many edge cases and examples within the system prompt itself.

The guide also gives an upper warning: "Avoid > 10,000 words". Its stated reason is that such a prompt is too long and brings diminishing returns.